To preserve the last two exchanges of an alternating user/assistant history in Python, set aside its final four messages, since every exchange is one `user` message and one reply. Slicing there means the preserved part starts on a `user` message, and everything earlier becomes the `messages` value for the Claude API compaction call.

```python
split = -2 * KEEP_TURNS  # KEEP_TURNS = 2
older, recent = history[:split], history[split:]
```

Anthropic's example of keep-tail compaction (beta header `compact-2026-09-04`) chooses its cut with these two lines.